**`Claude Code exited after an unrecoverable interface error` from a mod, before v2.1.289**

On Claude Code releases before v2.1.289, a session ended with `Claude Code exited after an unrecoverable interface error` when a mod's `ui.render` drawing threw an error in a transcript row. The `ui.render` hook supplies what a mod draws. The current report for this kind of error is a `threw while drawn` line, whose ending `the engine drew its own` means the site shows Claude Code's usual content.